Someone reading a vendor agreement report first sees when the search was run, which systems were checked and which were unavailable. Below that come a Relationship Overview, an Agreement Summary that gives the storage location of each executed copy, a Gap Analysis, Upcoming Actions, and Notes carrying context found in email and chat. This layout is the report format defined by the vendor-check skill in Anthropic's Legal Productivity Plugin.